Confirming that a customer's bucket is registered for Enterprise Frontier Safeguards (EFS) comes down to listing that customer's buckets and looking for it. The platform makes an authenticated Admin API call for this. Because the Admin API's word for such buckets is External Storage, the request to send is `GET /v1/organizations/external_storage`, which can be filtered by the customer's user profile ID.